Single sign-on with the terminal login is a prerequisite for console sign-in on a self-hosted Claude Managed Agents server. The console, which is the server's browser interface, signs people in through the identity provider application that was registered so that developers can log in from a terminal. Once that exists, give the application a second redirect URI: the server's HTTPS address, written with a trailing slash, as in `https://cma.example.com/`.